**Wiring Claude Security webhooks into Slack or Jira**

Claude Security webhooks can be wired into tools like Slack or Jira to alert a team about new findings, the vulnerabilities that Claude reports from its scans. Because new-finding events are pushed in real time, triage can start without anyone having to check the Claude Security dashboard. The webhooks are created in Claude Security settings. Claude Security is a beta feature of Claude.ai for Claude Enterprise accounts.